Domain-based trust policies are an optional control in Model Context Protocol (MCP) authorization, specification version 2026-07-28. An authorization server MAY implement them for accepting Client ID Metadata Documents, so that acceptance depends on domain. The requirement level is MAY, which leaves the choice to the implementer. Section 6.4 and Section 6.8 of the Client ID Metadata Document specification describe these policies.